`workspace:write:location` is the Zoom granular OAuth scope for changing Workspaces floor maps. In the Zoom plugin's granular-scopes reference (Anthropic's knowledge-work-plugins repository), it and `workspace:write:location:admin` are listed for two endpoints, Add or Update a Workspace floor map and Delete Workspace floor map. The read counterpart, `workspace:read:location` or `workspace:read:location:admin`, is listed for Get a workspace location floor map.